# From draft to production: the six stages of an openshell-policy policy

The openshell-policy reference in anthropics/claude-quickstarts takes the network policy of one kind of Claude Managed Agents agent, called a profile, through six stages in NVIDIA OpenShell sandboxes.

**Stage 1: a boundary is signed.** `ceiling.yaml` states the most access the profile may ever have. Claude may draft it, but a person signs it with `agentpolicy ceiling sign`.

**Stage 2: agents start minimal.** They begin with `base.yaml` and an empty `policy.yaml`, and denials are captured through OpenShell's structured denials and `policy.local`.

**Stage 3: expansions are proved.** Before anything else, `grow` proves each candidate policy against base + ceiling.

**Stage 4: review.** A Claude reviewer (`review.mode: claude`) approves, narrows or rejects. This optional step follows the deterministic gates and receives the agent's rationale marked untrusted. Approval outside the ceiling is impossible, and approval past OpenShell's risk findings requires an operator's permission. Narrowing takes the form of a rejection that says what to request.

**Stage 5: the policy converges.** `shrink` revokes unused grants and `promote` seeds the next run with accepted changes. Each is proved, and each yields a diff for a person to merge. Progress persists through the profile's `policy.yaml`, the ledger, promotion with session ids generalized, and `revoked.txt`, which stops removed rules from returning.

**Stage 6: the result is frozen.** Production uses `proposals: false`, `check` in CI and the dispatcher's proofs.

Two limits apply throughout. OpenShell allows only network rules to change mid-session, so a filesystem change means editing `base.yaml` and signing again. MCP and web tools bypass the sandbox and are not governed, so a session whose resolved agent has either receives no worker unless its profile accepts them.